**Q: Even a one-word "hello" turn fails on our self-hosted Claude Managed Agents server. That rules out streaming as the cause, doesn't it? A reply that small can't have streaming trouble.**

It doesn't rule it out. If your model gateway refuses streamed calls, every turn fails while streaming is on, whatever the reply's length. The problem that affects only long streamed replies is a different one, gateway buffering.

Your server streams unless it uses the `gateway` provider with `inference.gateway.streaming` off. Verify the gateway's address and credential, then read its log for refusals. If streamed calls are being rejected, try to make the gateway accept them. When that can't be done, turn off streaming: raise the gateway's and proxies' read timeouts, move to the `gateway` provider if needed, and set `inference.gateway.streaming` to `false`.